**Maintainer sponsorship and approval (SEP-2148)**

The Maintainer role in the Model Context Protocol (MCP) project is reached through two steps under SEP-2148, the MCP Contributor Ladder created on 2026-01-15 and now Final. An existing Maintainer or a Core Maintainer sponsors the candidate, and the Core Maintainers approve the appointment. Every contribution pathway can lead to the role, including code, specification work, documentation and community building. The specific scope that a new Maintainer receives aligns with the type of contribution they have made.